When Claude Code judges a session's link to its git worktree (isolated checkout) unsafe on an interactive resume, it drops that binding, provided transcript writes aren't suppressed, and lets the session go on with no isolation. Read the refusal text before acting, because no single fix applies. Some refusals call for recreating the worktree. Others call for a different path: `it contains the protected checkout`, for example, marks a parent of your main checkout that you shouldn't delete. The message for this outcome starts with `Did not re-enter your worktree <path>`.